**`--print` JSON output in Claude Code 0.2.117**

The `--print` flag's JSON output changed shape in Claude Code 0.2.117, released on May 17, 2025. It began returning nested message objects, a breaking change made for forwards-compatibility as new metadata fields were introduced. Three additions came in the same version: the `settings.cleanupPeriodDays` setting, the `CLAUDE_CODE_API_KEY_HELPER_TTL_MS` environment variable, and `--debug` mode.